**My understanding is that when ownership or fair use is murky, the ip-legal takedown skill raises it with a lawyer instead of quietly picking an answer. Is that accurate?**

Yes. The takedown skill in Anthropic's claude-for-legal repository follows the `## Decision posture on subjective legal calls` section of the practice profile, the configuration file that the ip-legal plugin's cold-start interview writes. Several doubts trigger that posture: whether a use is fair, whether your side is the rights holder, whether the work is actually yours, and whether fair use defeats a claim in a notice you received. In each case the instruction to Claude is "do not silently decide." Claude is told to surface the relevant factors and flag the question for attorney review.